`page` is an optional string query parameter of List Federation Rule Workspaces, the Claude API endpoint that lists workspaces where a federation rule is enabled. It is defined as an opaque cursor taken from the `next_page` field of a previous response. The endpoint accepts `page` without acting on it, and its `next_page` is always `null`, because all enablements are delivered in a single response.